A fault in Anthropic's own service is reported by the Claude API as a retryable error. Picture a batch script that translates product descriptions one by one and hits such a failure halfway through: it can send the failed request again. The response that marks this case has status code 500, and the `error.type` field in its body reads `api_error`.